Students in Hana's language-tutoring app are meant to stay on the lesson screen while they talk to their tutor. As product manager, she wants the video call to appear within the app itself, and her team wants control over how the call behaves there.

For her case, the Zoom plugin for Claude points to the Zoom Meeting SDK, the toolkit for embedding Zoom meetings. The plugin is partner-built and lives in Anthropic's knowledge-work-plugins repository. Its guide on meeting links versus embedding says to use the Meeting SDK when you must embed a meeting inside your app, or when you need SDK-level control over the experience.

Hana's app meets both conditions. The alternative, the `join_url` meeting link, suits sending people to the Zoom client or Zoom web client when no embedded UI is needed. For the build, the guide names the `zoom-meeting-sdk` skill, whose purpose is to embed meetings correctly.